A recruiter named Ifeoma meets with different hiring managers all day. She often walks in unsure which role was last discussed, because the history is split among the invitation, her inbox, Slack and a few documents.

She can set up a meeting-prep routine in her direct message (DM) with Claude Tag. A routine is an instruction given once that says when Claude should post and what to include. Each morning, Claude posts a prep note in the DM for each meeting on her calendar that day. It builds the note from the calendar event, her email and Slack threads with the attendees, and her documents.

The contents are hers to choose, since she can ask for whatever she wants to know before a meeting. Ifeoma might request the last decision on each role and any question still waiting on her. She needs her own Claude account in the organization to use DMs.